`/ultrareview` changed its local uploads on macOS and Linux in Claude Code 2.1.285 (September 29, 2026). Uploading a local repository began to require git 2.31 or newer. On those git versions a partial clone is sent as a working-tree snapshot. Symbolic refs are left out of the upload. Two kinds of checkout are refused: those made with `--separate-git-dir`, and those whose current branch is a symbolic ref.